An auction-catalog writer, sold to dozens of auction houses, is expanding from one cloud to several. Its lead engineer wants usage tied to each auction house and plans to paste the same setup steps into the runbook for every cloud.

Claude Platform's user profiles fit the goal: each end customer gets a profile, and requests that carry its ID are attributed to that customer. The runbook needs a separate entry per cloud platform, though, because the platform decides three things:

1. The organization that holds the user profiles.
2. What must be linked to that organization first.
3. Where the ID travels in each request.

Amazon Bedrock shows how much this varies. Profiles usually sit in a Claude API organization, AWS accounts get linked, and the ID goes in the request body. Claude Platform on AWS uses the `anthropic-user-profile-id` header, with nothing to link when its own organization created the profiles.